`injection_location` always comes back complete in responses for a Claude Managed Agents `environment_variable` vault credential. Both fields, `header` and `body`, are returned with their resolved values, even when the request named only one of them or left the object out. After a create call that sent `{"header": true}`, the response shows the defaulted field as well:

```json
"injection_location": { "header": true, "body": false }
```